Every lookup in a restaurant reservation bot returns within a second or two. Its developer, calling `claude-opus-5-6` through the Claude Messages API, wants each tool reply to state explicitly whether it succeeded, and wonders whether doing so drags in the machinery for long-running jobs.

It doesn't. The first result of any tool that the application runs can carry `status: "completed"` or `status: "failed"`:

```json
{
  "type": "tool_result",
  "tool_use_id": "toolu_01",
  "status": "completed",
  "content": "Table for 4 is available at 19:30."
}
```

Both values say that the call has ended, and such a call doesn't need the wait tool (`wait_20261101`) in `tools`. That tool belongs to async tools, where a call is answered with `status: "running"` and finished later. A block with `status` can't also have `is_error`, and in batch processing the `status` field isn't allowed at all.